**So I really like semantic commit messages and want Claude Code to always write them for me. My teammates don't much care. Should I just add a line to our project's CLAUDE.md?**

Keep that one out of the project file. Anthropic's June 18, 2026 article on steering Claude Code advises against writing personal preferences into a project-level CLAUDE.md, and "always use semantic commit messages" happens to be its example of a personal preference. Such preferences go in local files. All file-based ways of instructing Claude Code have a user-level counterpart, which loads for every session whichever repository you are in, so your preference travels with you. The article reserves project-level files for preferences that the whole team shares and that are specific to a given codebase.